**Leave off the IAM prefix when naming the WIF provider for Claude Code in GitLab**

The credential configuration in the example GitLab job that runs Claude Code on Google Cloud's Agent Platform builds its audience by joining a fixed prefix to a variable:

```text
"audience": "//iam.googleapis.com/${GCP_WORKLOAD_IDENTITY_PROVIDER}"
```

Since `//iam.googleapis.com/` is already written there, the stored value is only the Workload Identity Federation (WIF) provider's resource name, such as `projects/123456789/locations/global/workloadIdentityPools/my-pool/providers/my-provider`. That unprefixed name is what you save in the CI/CD variable `GCP_WORKLOAD_IDENTITY_PROVIDER`. Claude Code for GitLab CI/CD is a beta integration that GitLab maintains.